Branch B of the `tres-invoice-bill-matching` skill (TRES Finance plugin for Claude Code) handles a user who has an invoice or bill ID or number. Claude begins by resolving that identifier: it tries the TRES query `erpInvoices` first and then `erpBills` if the item is not an invoice. The order is reversed when the user said "bill". If the lookup by `id` returns nothing, Claude retries with the user's input as text:

```
freeText: $userInput
```